`ant_${VERSION}_linux_amd64.tar.gz` is the release archive from which a Linux GitHub Actions runner (`ubuntu-latest`) installs the `ant` CLI for the Claude API. The step pins a version, 2.24.0 here, downloads the archive from the `anthropics/anthropic-cli` releases on GitHub, and extracts the `ant` binary into `/usr/local/bin`. If the job runs `ant apply`, choose 1.30.0 or later.

```bash
VERSION=2.24.0
curl -fsSL "https://github.com/anthropics/anthropic-cli/releases/download/v${VERSION}/ant_${VERSION}_linux_amd64.tar.gz" | sudo tar -xz -C /usr/local/bin ant
```